**We set fallback up once at the start of the project, so I assumed it applies app-wide. Our retry logic proves otherwise. What's going on?**

That assumption is the problem: configuring fallback for Claude API refusals doesn't reach every request your application makes. A retry handler can resend a request without fallback, and background workers and subagents can do the same. When such a request is declined, no other model gets a turn and the refusal comes straight back.

If you rely on client-side fallback, there's a further limit. Its middleware handles only calls to the beta Messages methods, so a call made any other way bypasses it.

Trace each code path that calls Claude, starting with your retry handler, and confirm that the request it sends has fallback.